**Questions and answers about the CargoAi plugin for Claude**

*Which tools come with CargoAi?*
There are six on its Claude marketplace listing. The set consists of `search_rates`, `track_shipment`, `subscribe_shipment`, `unsubscribe_shipment`, `airline_contact` and `gha_information`.

*What kind of freight does CargoAi cover?*
The listing speaks of air cargo. That focus is stated in the tagline, "Instant air cargo rates, quotes & tracking".

*What can a person do with it from Claude?*
A person can look through rates and follow air cargo without leaving Claude. In the listing's words, users "Browse rates and track air cargo directly from Claude."

*How is CargoAi characterized, and for whom?*
According to its marketplace description, CargoAi is a freight agent powered by AI, and the people it helps are freight forwarders. The description credits it with two benefits for them: obtaining instant quotes and monitoring shipments, done faster and with less friction.

*How does CargoMart figure in?*
CargoMart is named in the last sentence of the CargoAi description: "Bring your CargoMart operations into the conversation." The listing thus presents the plugin as a way for a user's CargoMart work to become part of a chat with Claude.

*Where is the plugin found?*
Its page in the Claude marketplace is claude.com/marketplace/plugins/cargoai, where an "Add to Claude" link sits below the tagline.